**Which secret the Enterprise Admin Console will store**

A value starting with `GOCSPX-`, entered with **Tenant ID** left empty and **Authorization server** set to exactly `["https://accounts.google.com"]`, meets the conditions under which the Enterprise Admin Console stores an OAuth secret for a Claude Desktop managed MCP server. The secret has to belong to a Google OAuth client of the **Desktop app** type, the only kind the console keeps. Add it only if the identity provider won't allow sign-in otherwise. The field that holds it is **Client secret**.